**CreateVersion and ListVersions in the Claude Skills API**

CreateVersion and ListVersions work with the versions of a skill in the Claude Skills API, where skills are versioned. CreateVersion makes a new version of the skill identified by `skill_id`, and ListVersions returns that skill's versions.

```
POST /v1/skills/{skill_id}/versions    CreateVersion
GET  /v1/skills/{skill_id}/versions    ListVersions
```

The Skills API is out of beta, so these requests go without a beta header.